An HTTP 200 response from the Claude API with the following body means that a Managed Agents session has been permanently deleted:

```json
{
  "id": "sesn_011CZkZAtmR3yMPDzynEDxu7",
  "session_id": "sesn_011CZkZAtmR3yMPDzynEDxu7",
  "type": "session_deleted"
}
```

The session ID shows up twice, once under the deprecated `id` key and once under `session_id`, which is the key to rely on. This is what success looks like for the beta Delete Session endpoint, `DELETE /v1/sessions/{session_id}`.